# From calculator to Sections 8-11: the order of work in Step 4

Step 4 of the clinical-trial-protocol skill (anthropics/healthcare on GitHub) produces the assessment, statistical and operational sections of a trial protocol. Once the user has supplied the statistical parameters, the skill sets this sequence for Claude.

1. **Tell the user what is coming.** A message goes out first, explaining that the calculator will work out the per-arm sample size, allow for expected dropout, produce assumptions for the statistical section and store its output in `waypoints/02_sample_size_calculation.json`.

2. **Run the calculator.** For a continuous endpoint, such as a mean change from baseline, the call is:

```bash
python scripts/sample_size_calculator.py \
  --type continuous \
  --effect-size [user provided value] \
  --std-dev [user provided value] \
  --alpha [user provided or 0.05] \
  --power [user provided or 0.80] \
  --dropout [user provided or 0.15] \
  --design [superiority or noninferiority] \
  --output waypoints/02_sample_size_calculation.json
```

3. **Locate the template.** Claude opens `waypoints/intervention_metadata.json` and takes two fields. `protocol_template` gives a path, either `assets/[name].md` or one the user provided. `template_source` reads `"directory"` or `"user_provided"` and serves logging and debugging only.

4. **Gather context.** The template is read with attention to Sections 8-11. Claude then reads `waypoints/02_protocol_foundation.md` and `waypoints/03_protocol_intervention.md` for the study design, endpoints, population and Schedule of Activities, and adopts the quality principles "comprehensive over brief, specific over generic."

5. **Write.** Sections 8-11 follow the structure of the selected template and are adapted to the particular intervention and indication. The data come from the sample size results, the intervention metadata, the clinical research summary and the existing protocol draft.